**Troubleshooting background sessions in Claude Code agent view (research preview)**

Agent view (`claude agents`) lists Claude Code sessions that run in the background. Attaching opens one as a full conversation, and pressing `←` on an empty prompt in a session you started in the terminal moves it to the background.

**The row says `open this session to manage MCP servers`.** This kind of text appears after you send `/mcp` or `/install-github-app` to a background session. Attach by pressing `Enter` on the row, then retype the command at the session's prompt. For server management without attaching, open the peek panel with `Space` and send one of these:

```text
/mcp reconnect <server>
/mcp enable <server>
/mcp disable <server>
```

**Terminal scroll or tmux copy mode shows one screen only.** Background sessions have no terminal scrollback, so attached sessions are always fullscreen and the `tui` setting doesn't change that. Scroll with the mouse wheel, `PgUp` or `PgDn`; `Ctrl+O` opens transcript mode.

**A dialog ignores `←`.** Press `Ctrl+Z`. It detaches and returns you to your starting point, which is agent view if you attached there and your shell if you ran `claude attach`.

**A shell command stopped when the session moved to the background.** A command Claude is running in the foreground stops during the move, and Claude may run it again afterward. Next time, press `Ctrl+B` while Claude Code is still waiting, which converts it to a background command. Foreground subagents start over from the beginning if you press `←` a second time while they run.

**A prompt went missing during the move.** A prompt or `!` shell command entered as the session moves, or a prompt still waiting on hooks, stops or isn't sent. Open the session and press `↑` at its prompt to recover the text.